**Three Claude Code mods compared**

Claude Code mods are small TypeScript functions. Each one hooks into an action of Claude Code, such as a tool call, a permission request, or the drawing of part of the screen, and runs before that action, after it, or in its place. Anthropic's announcement of mods mentions three specific mods, and they serve different purposes.

| Mod | Kind | What Anthropic says or shows |
|---|---|---|
| The `git push` example | Illustration in the announcement | It holds `git push` and raises a "Push guard" question in the terminal. |
| `/diff` | Built in | It is now a mod, which users can turn off or replace. |
| `sec-default` | Built in | It loads first on Team and Enterprise plans and on any machine with managed settings. |

The `git push` example concerns a single command. The picture that accompanies the announcement shows the push being held, along with the question that the mod puts to the user in the terminal.

With `/diff`, a built-in part of Claude Code has become a mod. A user who does not want it can turn it off, and a user who prefers something different can replace it.

The role of `sec-default` is to restrain other mods. Anthropic describes it as designed to stop mods that users install from doing risky things, such as overriding permission deny rules. Mods in general are not sandboxed, and Anthropic advises installing them only from trusted sources.